`/status` in Claude Code shows a **Sandbox not running** line, with the reason, when the Bash sandbox has failed its startup check. A missing bubblewrap installation on Linux or WSL2 is one example of such a failure. The line requires Claude Code v2.1.327 or later. It matters because Claude's commands run unsandboxed by default after the check fails.